Tomás manages a design-systems team, and his director has asked him to pilot a way of getting Claude Code to follow company standards. He has thirty candidate documents and no idea which to begin with. Meanwhile, half of the marketing pages use the old product name in button text and half use the new one.

That mismatch points to his first skill. A skill is a folder containing a `SKILL.md` file that tells Claude when it applies and what to do. The way to begin is to pick one piece of knowledge that is enforced inconsistently today, such as a security standard, an API design convention, or a brand rule. The naming rule is a brand rule and qualifies.

As for authorship, an engineer writes the skill from the policy owner's source of truth, using Claude to help. Here a front-end engineer works from the brand lead's written guidelines.